**I keep mixing up the two older computer use versions and their headers. Which goes with which, and what do the SDKs call the setting?**

The dates match. Tool version `computer_20251124` pairs with the beta header value `computer-use-2025-11-24`, and `computer_20250124` pairs with `computer-use-2025-01-24`. Both earlier versions of the Claude computer use tool are in beta, and each needs its header on every request:

```
anthropic-beta: computer-use-2025-11-24
```

With an Anthropic SDK, call through the beta namespace and pass the value in `betas`. The spelling differs in some languages: C# and Go use `Betas`, Java uses `.addBeta()`, and Rust uses `.add_beta()`. The newer `computer_toolset_20260801` toolset is sent with no beta header.